**Two engineers plan a Claude Code adoption dashboard**

Priya and Tomás work at a company on Claude Enterprise and want a dashboard that shows how developers use Claude Code and Cowork.

**Priya:** We already collect OpenTelemetry (OTEL) from Claude Code monitoring and Cowork's OTEL logging. Do the Compliance API session endpoints duplicate it?

**Tomás:** There's overlap, but the two serve different needs. OTEL sends telemetry one event at a time to infrastructure we operate, while the activity is going on. The Compliance API hands us per-session transcripts that Anthropic retained, and we fetch them afterward.

**Priya:** OTEL can capture prompts and responses too. We could take the sample conversations from there.

**Tomás:** It can, but for getting the content of Cowork and Claude Code sessions, Anthropic's recommendation is the Compliance API. I'd follow that for the conversation panel.

**Priya:** Then how does a row from our telemetry store meet a Compliance API record?

**Tomás:** Both carry the same organization and user identifiers, so we join on those.

**Priya:** What about the Activity Feed? Does it have conversation text?

**Tomás:** No. That part of the Compliance API logs who did what and when: authentication, chat creation, file uploads, project changes, administrative actions. Prompts and model responses inside chats or messages aren't in it.

**Priya:** Finance also asked for a spend column. Can I total the tokens from the transcripts?

**Tomás:** Transcripts have no token usage, cost, or latency, whether they're local sessions on users' machines or remote sessions in the cloud. Token usage and cost come from the Claude Enterprise Analytics API. Thinking blocks and raw file bytes are missing from both kinds as well, so don't design a panel around those.